All two hundred venues get compared, yet the wedding-planning app never shows the agent's closing recommendation, because its code disconnects as soon as the comparison job reports that it ended. With dynamic workflows in Claude Managed Agents (beta), `workflow_run.status_ended` closes one run, not the work. The agent next takes a turn on the run's ending notice, and it may start another run in that turn. The client should forget the run's ID, log the result type and go on reading. In TypeScript:

```typescript
case "workflow_run.status_ended":
  openRuns.delete(event.workflow_run_id);
  console.log(`Run ${event.workflow_run_id} ended: ${event.result.type}`);
  break; // leaves only the switch
```

Reading stops later, at a `session.status_idle` with stop reason `end_turn` while `openRuns` is empty, or at `session.status_terminated`. One exception applies to the agent's turn: a run ended by the session being archived or terminated gets no notice and no turn, and `session.status_terminated` follows.